**How to build a first Claude Cowork skill, following Jamf's approach**

These steps draw on the advice and experience that Nick Benyo, a software engineer at Jamf, shared with Anthropic. A skill here is a guided workflow in Claude Cowork that teammates can run again.

**1. Choose the workflow.** Benyo recommends not overthinking the first skill: "Pick a workflow that’s annoying, structured, and repeatable, and build it." Jamf's example was the engineers' self-evaluation, based on a performance review spreadsheet with seven areas and levels running from Associate to Principal, where some competencies don't apply depending on the role.

**2. Check it for structure.** Look for high-value knowledge work with a checklist to get through, inputs to collect, data to pull in and outputs to produce. Jamf's skill collects the engineer's name, level and role type, then builds a personalized checklist of competencies from them.

**3. Lean into the interactive elements.** Benyo lists the task list, the ask-question feature and the MCP calls visible on the side, and suggests thinking of Cowork as a canvas with interactive elements to fill.

**4. Build it.** By Benyo's account, the self-evaluation skill took under 45 minutes, covering a conversational UI, branching logic, role-based filtering, Jira integration, progress tracking and structured file export. He recalled that a comparable project at a previous employer needed a full team for three months.

**5. Test with a prompt.** Rather than run every question, Benyo instructed the skill to sample a few from each competency. It adjusted on the fly without a code change or redeployment, and he said the test framework was running in a single prompt.